**First reply to the tool call: `status: "running"` plus some `tool_reference` blocks. Rejected. I changed it to a final result with a one-line summary and got a different 400. Why?**

You hit two separate Messages API rules. The first error, ``a `tool_result` that holds a `tool_reference` block``, appears because a running result can't carry those blocks. When the offending result is the call's first one, let the tool finish, then send one final result in its place.

Your summary line caused the second error, `cannot be mixed with other content`. A tool result that has `tool_reference` blocks can't have text, an image, or a document next to them. Delete the summary so that the final result's `content` consists of the `tool_reference` blocks and nothing else.